**Q: My Claude agent's context balloons after a couple of turns. I assumed its note-taking was the culprit, so should I cut that?**

Check the tool results first. Large results such as file reads are what make an unmanaged agent's context grow fast. In the baseline run of the Claude Cookbook context engineering notebook (March 20, 2026), which had no context management, four `read_file` calls in one turn raised context from 1,058 to 166,043 tokens. Four more later raised it from 168,242 to 332,821 tokens.

Notes were minor by comparison. Each turn that called `record_finding`, the notebook's note-recording tool, added only about 2,000 to 2,500 tokens: 166,043 to 168,242, then 332,821 to 335,279. Tool-result clearing targets this kind of bloat by dropping old, re-fetchable results while keeping the record that each call happened.